An office manager at a moving company, whose quote assistant runs on Claude Platform on AWS, plans to pre-create dashboard accounts for two developers. She also wants a quick way for them to confirm that they landed in the company's AWS-backed organization.

There is nothing to pre-create. The first time someone signs in from the AWS Console, the platform provisions their Claude Console user just-in-time. The Console's **Members** page is not applicable on Claude Platform on AWS, because AWS IAM manages access; what the developers need is an IAM role with the `aws-external-anthropic:AssumeConsole` permission.

For the confirmation, they can look at the bottom-left of the Claude Console sidebar. After a sign-in from the AWS Console, an **Account managed by AWS** indicator appears there, and the Console is scoped to the company's Claude Platform on AWS organization.